# Function Tools or QueryEngine Tools for a Claude-Backed LlamaIndex Agent

The Claude Cookbook's "ReAct agent" notebook, published March 2, 2024, demonstrates tool-based reasoning and action workflows in Python with LlamaIndex and Claude. It covers two kinds of tools, and the job at hand decides which one fits.

**Choose a function tool when the job is code you can write as a Python function.** The notebook's case is a calculator. Add type hints and a docstring, then wrap the function:

```python
from llama_index.core.tools import FunctionTool

def add(a: int, b: int) -> int:
    """Add two integers and returns the result integer"""
    return a + b

add_tool = FunctionTool.from_defaults(fn=add)
```

**Choose a QueryEngine tool when the answer lives in a document.** This is RAG: the PDF is loaded, indexed and turned into a query engine. The notebook does this separately for the Uber and Lyft 2021 10-K SEC filings, giving each its own index and engine. For Lyft:

```python
from llama_index.core import SimpleDirectoryReader, VectorStoreIndex
from llama_index.core.tools import QueryEngineTool, ToolMetadata

lyft_docs = SimpleDirectoryReader(input_files=["./data/10k/lyft_2021.pdf"]).load_data()
lyft_index = VectorStoreIndex.from_documents(lyft_docs)
lyft_engine = lyft_index.as_query_engine(similarity_top_k=3)

query_engine_tools = [
    QueryEngineTool(
        query_engine=lyft_engine,
        metadata=ToolMetadata(
            name="lyft_10k",
            description=(
                "Provides information about Lyft financials for year 2021. "
                "Use a detailed plain text question as input to the tool."
            ),
        ),
    ),
]
```

Here you write the tool's name and description yourself in `ToolMetadata`, while the function tool was built from the function alone.

The choice does not change how the agent is built. Either list goes to the same constructor, for example `ReActAgent.from_tools(query_engine_tools, llm=llm, verbose=True)`, where `llm` is the Claude model object.